**A `batch_tool` call gets one result**

`batch_tool`, the optional meta-tool in the Claude Cookbook pattern published March 5, 2025, wraps several invocations of other tools inside its input. Claude's call to it is still one `tool_use` block, so the client returns one `tool_result`. The Python helper `process_tool_with_maybe_batch` runs each invocation through `process_tool_call`, the function that dispatches a tool by name, and joins the outputs with newlines. Its batch branch reads:

```python
if tool_name == "batch_tool":
    results = []
    for invocation in tool_input["invocations"]:
        results.append(
            process_tool_call(invocation["name"], json.loads(invocation["arguments"]))
        )
    return "\n".join(results)
```